Thinking budgets and the sampling parameters `temperature`, `top_p` and `top_k` must come out of Messages API requests that move from Claude Opus 4.1, 4.5 or 4.6 to Claude Opus 5.6, which rejects them and always thinks. Requests from Opus 4.1 or 4.5 must also stop ending `messages` with a prefilled assistant turn (prefill). Cost estimates should weigh two effects: identical text can use more tokens, while Claude Opus 5.6 charges less per token than these three models.